**Device configuration for the Claude Science desktop app**

Device configuration is the control that turns off telemetry, error reports, and feedback in the Claude Science desktop app. It can also relocate the local data folder, where the app keeps conversation history, project files, artifacts, saved memory, and most settings. Telemetry has no organization setting, so the device is where it gets switched off. The standalone app closed on December 16, 2026 (January 8, 2027 for Enterprise).